A fleet-dispatch service summarizes driver notes with the Claude API through a hand-written HTTP client. Its developer has just traded an identity provider's JWT for Anthropic access and has been refreshing on a guessed timer, unsure what the reply tells her.

The Workload Identity Federation (WIF) exchange at `POST /v1/oauth/token` returns a standard OAuth 2.0 token response, as in RFC 6749 §5.1, with four fields:

- `access_token` is a string holding the short-lived Anthropic token, prefixed `sk-ant-oat01-...`.
- `token_type` is always the string `Bearer`.
- `expires_in` is an integer counting the seconds until the token expires.
- `scope` is a string naming the OAuth scope granted by the matched federation rule.

She can replace the guessed timer with one based on `expires_in`. The token travels on API requests in this header:

```
Authorization: Bearer <token>
```